The Code of Conduct of Anthropic's GitHub repository anthropics/claude-for-legal applies to all project spaces. It names issues, pull requests and discussions, and adds "any other communication channels associated with this project." Its reach also goes beyond those spaces, since it applies when an individual is representing the project in public spaces.